The head of growth at a freemium software company is asked by the board whether adding a better AI model can change revenue, not just user sentiment. He looks for a company that reported both sign-up and retention numbers. Tabnine, an AI coding assistant, did so in Anthropic's case study. Since integrating Claude, Tabnine has seen a 20% increase in free-to-paid user conversions, meaning more free users moving to paid plans. It also saw a 20-30% decrease in monthly customer churn, the share of customers leaving each month. The growth lead can present both figures as Tabnine's reported results after adding Claude, one on the way in and one on keeping customers.